Students at a pottery studio got no kiln schedule on Friday night, though an agent normally prepares one weekly. The developer needs to know what went wrong and which agent version was involved.

The job is a scheduled deployment in Claude Managed Agents (beta header `managed-agents-2026-04-01`), where every trigger attempt writes a deployment run record. When the environment has been archived, the record looks like this:

```json
{
  "type": "deployment_run",
  "id": "drun_01abc124",
  "deployment_id": "depl_01xyz",
  "trigger_context": { "type": "schedule", "scheduled_at": "2026-05-09T00:00:00Z" },
  "session_id": null,
  "error": { "type": "environment_archived_error", "message": "environment `env_01abc` is archived" },
  "agent": { "type": "agent", "id": "agent_01ghi789", "version": 3 },
  "created_at": "2026-05-09T00:00:01Z"
}
```

`session_id` is null because no session was created. The `error` has the type `environment_archived_error` and a message naming the archived environment. The failed record still identifies the attempt: `id`, `deployment_id` and `created_at` are present, `agent` gives the agent's `id` and `version`, and `trigger_context` shows the scheduled time that triggered it.